Fourteen days after delivery, a lifecycle rule expires the reports that Amazon S3 places in your Sealed Safety Data bucket. Reports for `slab/` and `media/` arrive daily under `inventory/`, while the pair for the matching prefixes under `safeguards-data/` goes to `safeguards-data/inventory/`. The bucket policy includes permission for these deliveries. They are S3 Inventory reports, configured by the setup file for customer-owned storage in the Enterprise Frontier Safeguards beta.